To call a business's platform on behalf of a customer or merchant, a Claude Commerce Agents backend needs a credential, and the model must never hold it. Placement depends on the kind. A service credential is passed in when the backend is constructed. A token specific to one customer is attached to a subclass of the session context, or else written to a store by the host at sign-in and read back by the backend using the customer id. Anthropic's anthropics/commerce-agents repository sums this up as keeping the credential beside the identity.